**How many titles a thinking block can hold**

Zero or more titles in a reasoning block of a streamed response, and no more than one in a progress update block: these counts describe a beta display option of the Claude Messages API. Streaming is a condition for the thinking titles in reasoning blocks. To select the option, set `display` in the `thinking` object to `"titles"` and include the beta header `thinking-display-titles-2026-12-01`.

```json
"thinking": {
  "type": "adaptive",
  "display": "titles"
}
```